**Why can't anyone on our Team plan find `/web-setup`?**

*We're all signed in to Claude Code with claude.ai accounts, yet the command for connecting GitHub from the terminal isn't there. Is our install broken?*

This is the default behavior on Team and Enterprise plans. Claude Code hides `/web-setup` there because it depends on the Quick setup toggle, which stays off until an Owner of the organization turns it on.

You have two options. Ask an Owner to enable Quick setup if you want to connect GitHub for cloud sessions through the GitHub CLI. For as long as the toggle is off, connect GitHub from the browser instead.